**`inputNeededNotifEnabled` and the value saved to the account**

`inputNeededNotifEnabled`, the Claude Code setting for phone pushes when a permission prompt or question awaits input, appears in `/config` as **Push when actions required**. The row is visible only with feature-flag fetching on. Notifications follow the value saved to the account, and changing the row is what saves that value. A value set in `~/.claude/settings.json` shows in the row, so if the row already displays the wanted value, the user changes it and then changes it back.